**I'm new to the Zoom Video SDK for Web. If my app joins a session where people already have their cameras on, should I just listen for video events, or do something extra when I join?**

Do something extra. The "Singleton Hierarchy: Navigation Guide" for the Video SDK for Web, part of the partner-built Zoom plugin in Anthropic's knowledge-work-plugins repository, lists this as one of its practical rules: an app that joins mid-session should render the participants who are already there, once it has joined. Listening for `peer-video-state-change` is a separate pattern in the same guide. For the mid-session case, wait until `client.join(...)` finishes, get the media stream with `client.getMediaStream()`, fetch everyone with `client.getAllUser()`, and attach video for the other users whose cameras are on.